# Setup walkthrough: vim modes for the Claude Code prompt

**Turn it on.** Claude Code supports vim-style editing of the prompt input. Open `/config` and change Editor mode, or set `"editorMode": "vim"` in `~/.claude/settings.json`.

**Learn the way into NORMAL mode.** NORMAL mode is where keys act as commands. From INSERT mode (typing text) or VISUAL mode (selecting text), press `Esc` or `Ctrl+[`. Terminals that use the Kitty keyboard protocol need Claude Code v2.1.242 or later for `Ctrl+[`.

**Learn the ways out of it.** Each of these keys works from NORMAL mode:

| Key | Result |
| :- | :- |
| `i` / `a` | Insert before / after the cursor |
| `I` / `A` | Insert at the beginning / end of the line |
| `o` / `O` | Open a line below / above |
| `v` | Begin a character-wise visual selection |
| `V` | Begin a line-wise visual selection |

**Optionally add a two-key exit.** If you'd rather not reach for `Esc`, the `vimInsertModeRemaps` setting maps a sequence typed in INSERT mode to Escape. This `~/.claude/settings.json` enables vim mode and makes `jj` return you to NORMAL mode:

```json
{
  "editorMode": "vim",
  "vimInsertModeRemaps": { "jj": "<Esc>" }
}
```

Choose a sequence of exactly two printable characters, typed one after the other, and press the second within one second of the first. The target must be `"<Esc>"`, since nothing else is supported. Keep the remap out of a project's `.claude/settings.json` and `.claude/settings.local.json`, where Claude Code ignores it.